Thousands of times a day, a ride-sharing app turns a passenger's typed pickup note into one tidy line for the driver. It already runs on Claude Haiku 5.5, and the developer wants each call to be quicker and cheaper without switching models.

Effort is the setting to change. On Claude Haiku 5.5 it is the main control for both speed and cost, and its `low` level is the cheapest and fastest. In a Messages API request, the level is passed inside the `output_config` parameter, as this Python SDK call shows:

```python
client = anthropic.Anthropic()

message = client.messages.create(
    model="claude-haiku-5-5",
    max_tokens=1024,
    output_config={"effort": "low"},
    messages=[
        {
            "role": "user",
            "content": "Rewrite this pickup note in 1 sentence for the driver: [note]",
        }
    ],
)
```

`output_config` sits beside `model`, `max_tokens` and `messages`, and the `"effort"` key inside it carries the level.